**Send to (designs in Claude Desktop on 3P)**

**Send to** is the list of outside apps that appears when a user of Claude Desktop on third-party (3P) opens a design and clicks **Export**. It requires Claude Desktop 20.10192.0 or later and sends the design to an app such as Canva, Gamma, or Miro. The list doesn't show every supported app. An app appears only if its connector is set up for that user and the user hasn't turned it off. The option covers designs only and isn't available for slide decks.